# Decision Guide: Where to Run the Blender Connector for Claude

The Blender connector, made by the Blender developers and released as part of Claude for Creative Work, gives Claude access to a scene open in Blender. Which Claude product you use determines whether it is available and how you set it up.

| Where you work | Does the connector work? | What to do |
|---|---|---|
| claude.ai in a web browser | No | Switch to Claude Desktop. |
| Claude Desktop | Yes | Browse connectors, search for Blender, and add it. Then install the required add-on in Blender. |
| Claude Code or another MCP client | Yes | Follow Blender's MCP server documentation, and for Claude Code the Claude Code MCP guide. |

**Why the browser is ruled out.** The connector depends on Blender running on the same machine as Claude. Someone who normally chats on claude.ai therefore needs Claude Desktop for Blender work.

**What Claude Desktop users should remember.** Adding the connector from the directory covers only Claude's side. Blender needs its own add-on installed before the two can talk to each other.

**Why other clients are possible.** MCP is the Model Context Protocol, an open standard, and the Blender connector is built on it. That foundation means Claude Desktop is not the only client that can use the connector. A person who already works in Claude Code can use it from there.